**Why a differently labeled `--plugin-dir` plugin replaced my Claude Code marketplace plugin**

An installed plugin with the id `hello@example-marketplace` can be displaced in a Claude Code terminal session by a `--plugin-dir` plugin called `hello-plugin`, although the two labels look different. This occurs when the installed plugin's own manifest contains `"name": "hello-plugin"`. To predict such a collision, open both manifests, because Claude Code's precedence order for name conflicts matches plugins by manifest name.